A developer building a newsletter tool has mistyped cron strings before and only noticed a week later. This time he wants proof right away that his agent will run on Friday evenings.

Creating a scheduled deployment in Claude Managed Agents (beta) returns a deployment object that supplies it:

```json
{
  "id": "depl_01xyz",
  "status": "active",
  "paused_reason": null,
  "schedule": {
    "type": "cron",
    "expression": "0 20 * * 5",
    "timezone": "America/New_York",
    "last_run_at": null,
    "upcoming_runs_at": [
      "2026-05-09T00:00:00Z",
      "2026-05-16T00:00:00Z",
      "2026-05-23T00:00:00Z"
    ]
  }
}
```

The list in `schedule.upcoming_runs_at` holds the next fire times, which he can compare with what he intended. These three are a week apart, and midnight UTC on Saturday May 9 corresponds to 8 PM Friday in New York. The object also shows the deployment's `id`, a `status` of `"active"`, and `null` for both `paused_reason` and `last_run_at`.